A research agent in Claude Managed Agents (beta) that delegates to copies of itself may meet requests with far more reading than a few copies cover well. Its `system` prompt therefore names a trigger, such as: "When a request needs dozens of sources read, start a workflow run that reads them in parallel and combines the findings." The sentence belongs there because the basic `{"type": "self"}` roster setup keeps dynamic workflows active, through `"workflows": {"type": "enabled"}` in the `multiagent` block.